# Review comments on a rollout plan for Claude's financial services plugins

A research firm drafted a plan for adopting Anthropic's financial services plugins for Claude. Four lines drew comments from the reviewer.

**Plan:** "Market data is included once the core plugin is added."
**Comment:** Connectors are included, but data access may not be. The financial analysis core plugin ships MCP connectors to third-party providers such as Daloopa, Morningstar, S&P Global, FactSet, Moody's, MT Newswires, Aiera, LSEG, PitchBook, Chronograph, and Egnyte. Any of them may call for a separate subscription or API key from the provider, so ask each provider for details.

**Plan:** "The repository has only Anthropic-built plugins."
**Comment:** It also holds partner-built plugins from LSEG and S&P Global. These bring each partner's financial data and analytics directly into Claude and belong on the evaluation list.

**Plan:** "Analysts will change their process to match the plugins."
**Comment:** The plugins are meant as starting points, so the fit can run the other way. The firm can put its terminology, processes, and formatting standards into skill files, swap or add MCP connectors for its own data providers, and adjust workflow instructions. That can be done by asking Claude to customize a plugin or by editing the files in the firm's own copy of the repository.

**Plan:** "Customization waits for engineers and new infrastructure."
**Comment:** Neither is required. The plugins are file-based, and although a skill may carry executable Python, JavaScript, or Bash scripts in an optional `scripts/` directory, a plugin can be customized with no code and no infrastructure setup.